Through its gateway, a small infrastructure company sells Claude API access to other businesses. Its developer registered the first buyer with Anthropic without setting any type, and the record came back labeled as someone who uses a product.

That record is a user profile, and the label is its `access_type`. Leaving the field out sets the default, `application`, which is meant for an end customer who uses your product. A company that buys API access from you, such as through your gateway, needs `passthrough`. Since that isn't the default, the request has to include it, as in this Python SDK call:

```python
import anthropic

client = anthropic.Anthropic()

profile = client.user_profiles.create(
    access_type="passthrough",
    external_user_details={"reference_id": "cust-8f2a1c", "country": "US"},
)

print(profile.id)
```

For an end customer who only uses a product, omitting `access_type` is correct.